Only 36 tokens had to be newly stored when a user followed up with "Who are Mr. and Mrs. Bennet?" in a conversation whose system prompt contained all of Pride and Prejudice. The 187,360 tokens stored during the first exchange came back in full as a cache read on this second one. These counts were recorded on `claude-sonnet-4-5` in a Claude Cookbook multi-turn demonstration dated August 14, 2024, and the Claude API feature responsible for them is prompt caching.